An IT administrator named Graham is updating a dozen workstations for a team moving its Python tools to Anthropic's renamed agent library. On one freshly imaged laptop, the first command prints a warning, and he stops, thinking the migration has failed:

```bash
pip uninstall -y claude-code-sdk
```

```
WARNING: Skipping claude-code-sdk as it is not installed.
```

Nothing has gone wrong. When migrating a Python project from the Claude Code SDK to the Claude Agent SDK, pip prints this message if the old `claude-code-sdk` package isn't installed. The warning is expected in that case, and Graham can continue to the next step:

```bash
pip install claude-agent-sdk
```

The developers then replace `claude-code-sdk` in `requirements.txt` or `pyproject.toml` if it is listed there and switch their imports from `claude_code_sdk` to `claude_agent_sdk`.